The "Agent State Management" pattern is one of the common patterns described by the plugin-settings skill, part of the plugin-dev plugin in anthropics/claude-plugins-official. It uses a Claude Code plugin settings file to hold agent-specific state and configuration in YAML frontmatter, while the markdown body below carries the task assignment and its success criteria. The skill's sample is `.claude/multi-agent-swarm.local.md`:

```markdown
---
agent_name: auth-agent
task_number: 3.5
pr_number: 1234
coordinator_session: team-leader
enabled: true
dependencies: ["Task 3.4"]
---

# Task Assignment

Implement JWT authentication for the API.

**Success Criteria:**
- Authentication endpoints created
- Tests passing
- PR created and CI green
```